Chunk, CircleCI's Claude-powered agent for CI/CD-related (continuous integration and continuous delivery) maintenance, was built by a team of 8 CircleCI engineers. According to the CircleCI case study, the team had working prototypes in days and moved from those prototypes to production-ready capabilities in weeks.